**Q: In our channel shared with a supplier, Claude sometimes chimes in on my teammates' messages without being tagged, but I've never seen it do that for the supplier's folks. Is that deliberate?**

Yes. In a Slack Connect channel, which is a channel shared with another company, Claude Tag treats unmentioned messages differently by sender. While the channel's **Respond automatically** setting is on, messages from your own members that don't mention Claude reach it, and it may reply to some of them on its own. Outside the threads Claude is part of, messages from the other company's people that don't mention Claude reach it only as context, not as requests. To get an answer, they mention `@Claude` or reply in a thread Claude is already part of.